**Does a negotiated discount let an agent run longer under its cap?**

It does not. Take a company with discounted pricing that caps a Claude Managed Agents session (beta) at $5, written as `"500"` cents. That session pauses once its consumption, valued at public rates, totals $5, even though the company's billed spend might be less. The budget follows the undiscounted measure, which Managed Agents terms the list cost and which is distinct from the contracted price.